At a regional hospitality group on a Claude Enterprise plan, the Owner keeps getting messages from hotel managers who get stuck at the login screen of an internal app. She would like them to reach the app through Claude without each one completing a sign-in.

The **Auto-connect** option for a custom connector addresses this. A custom connector links Claude to a remote MCP (Model Context Protocol) server by its URL. Where the **Add custom connector** dialog offers **Auto-connect**, members connect without signing in themselves.

It appears only in dialogs that offer it, so she may not see it. The setup also comes after the connector exists: she first adds the connector under **Organization settings > Connectors**, then configures Auto-connect by following the Claude support article "Auto-connect your organization's apps to Claude" at support.claude.com.